**Mid-conversation system messages: Claude Code's retry**

Mid-conversation system messages are `role: "system"` entries inside the `messages` array, which Claude Code uses for some reminder and attachment text with Claude Opus 4.8, models released after it, and unrecognized model IDs. When the upstream provider behind an LLM gateway rejects such an entry, Claude Code moves the system text into user messages and retries once. After a successful retry, later requests in the conversation keep that text in user messages until the developer runs the `/clear` command or the conversation compacts.